**Deny rules that take effect on entering a worktree in Claude Code**

PowerShell can turn off on Windows when Claude moves into a git worktree whose rules contain a Bash deny. That outcome comes from a change released on January 6, 2027 in Claude Code 2.1.361, under which a worktree's `permissions.deny` rules are applied at the moment of entry and every rule other than the edit rules is named. The behavior belongs to `EnterWorktree`.